**Where does regulatory-legal's `/policy-redraft` look up policy owners? And will it comment on my setup every run?**

In Anthropic's claude-for-legal repository, the `/policy-redraft` skill of the regulatory-legal plugin reads both the policy library index and the policy owners from one config file:

```
~/.claude/plugins/config/claude-for-legal/regulatory-legal/CLAUDE.md
```

Fallback behavior applies only when a value the skill needs is empty or still reads `[PLACEHOLDER]`. The two cases it covers are a missing policy owner and an empty policy library when the gap names no specific policy. When the values are populated, the skill tells Claude to say nothing about config, so a complete setup should draw no remarks.